**Glossary: the vocabulary of the EFS workspace policy**

Enterprise Frontier Safeguards (EFS) is a beta feature of Claude Platform that you set up in the Claude Console. The terms below come up when an organization sets rules for the workspaces it hasn't created yet.

**Policy for new workspaces.** An organization-wide setting in which you select the settings for new workspaces, so that they use EFS controls. It is the fourth of five setup parts, and it is optional.

**Organization view.** The view of the Data retention page (platform.claude.com/data-controls/retention) that appears when **Organization** is selected at the top. **Policy for new workspaces** is found there.

**Who reviews flagged cases?** The policy setting through which you require Anthropic Human Review to be on or require it to be off. In a workspace that uses EFS, Anthropic Human Review is always off, and the organization reviews the Safety Cases that Anthropic sends.

**General requirement.** An informal name for a policy that demands customer-owned storage (your own bucket) or a customer-managed key (your own encryption key) without saying which one.

**Named bucket or key.** The narrower alternative, in which the policy identifies one specific bucket or one specific key for new workspaces.

**Refusal.** Anthropic's response to a request that breaks the policy. Requests to create a workspace and requests to change one are both refused when they break it.

**Existing workspace.** A workspace that was created before the policy was set. Saving the policy leaves its settings as they were.